**Best way to get a one-pager I made in Claude to a customer: invite them to it, or something else?**

Export the one-pager as a PDF and attach the file to your email. A PDF works for any customer. Sharing directly from Claude has two conditions. Your organization's settings decide whether decks and designs can be shared with people outside it, and anyone you invite by email also needs a Claude account. If you don't know whether your customer has an account, or whether your organization permits outside sharing, the PDF route avoids both questions. Before sending, read the page for internal numbers such as pipeline coverage or deal size and remove any you find.